Every new hire at a robotics startup gets read-only access to the shared Google Cloud project. An engineer on the fleet-monitoring tool intends to put the bucket for Claude's safety records there too, figuring that read-only is harmless.

With customer-owned storage in Enterprise Frontier Safeguards (EFS, in beta), project roles reach the bucket's contents. A person with the Viewer role on the project can download objects from every bucket in it. That includes any Transcripts and Safety Case files, which aren't sealed, so whoever downloads them can read them. People with the Editor or Owner role can go further and change or delete the objects.

The engineer should review who holds those three roles before choosing the project. The same access matters when sharing: one project should serve more than one Anthropic organization only if the startup accepts that its Viewers, Editors and Owners have this reach.